Covering several organizations under one parent takes either one key per organization or a single key that spans them all. A new Enterprise Admin API key made in claude.ai reaches just your own organization, although older claude.ai or Claude Console keys with cross-organization reach don't lose it. Creating a spanning key has two conditions: the parent organization includes a Claude Enterprise organization, and the parent is enrolled in Centralized Management.